**Valid token, no entitlement: returning `403` to Claude Desktop**

Someone can hold a perfectly valid bearer token and still have no right to a Claude Desktop configuration, because the token establishes identity only. That caller should receive a `403`. Entitlement is decided by looking the caller's identity claim up in the organization's directory. The `email` and `preferred_username` claims are not enough on their own for that decision, since both can change and guest or external-identity users may lack them. This directory check is the authorization step of a bootstrap server, the organization's HTTPS endpoint for per-user settings.